A line cook named Javier knows he wants a loose leaf tea sampler and rechargeable hand warmers for his wife, but those are only general ideas. He needs actual items, prices, and somewhere to get them before the week ends. Claude can search the web for products that match criteria he sets. The request works when it spells out price, quality and how he wants to buy: "Search the web for specific products under $25 that have good reviews. I'd prefer options I can pick up at stores near me this week, but show me online options too in case I need to order." That moves him to specific items with prices and availability. Web Search needs to be enabled; in the new Claude experience there's no toggle, and Claude searches when it helps.